**Q: We host our Node packages on our own npm-compatible registry. Can the MCP Registry point at that?**

Not at present. For npm packages, the MCP Registry, which is itself in preview, currently supports only the npm public registry at `https://registry.npmjs.org`. A Model Context Protocol (MCP) server that you want to list as an npm package has to be on that public registry.

To declare the package as npm, set `"registryType": "npm"` on its entry in the `packages` array of `server.json`, the file that describes your server:

```json
{
  "registryType": "npm",
  "identifier": "@username/email-integration-mcp",
  "version": "1.0.0",
  "transport": { "type": "stdio" }
}
```